**Huge file reads crowd the window**

Marcus runs a log-analysis agent on the Claude API. Each file it opens is enormous, and old contents sit in context long after they were useful, although the files are still on disk.

Large tool results that can be fetched again call for tool-result clearing first. Clearing drops old results while keeping the record that each call happened, and it is lossless as long as the tool can be called again.

The symptom to watch for is the agent re-reading what was just cleared. If Marcus sees the same file opened again right after a clearing step, he should tune the `keep` and `trigger` settings and rerun his workload. Clearing is a poor fit when the agent must see past results in full, such as comparing passages from several documents side by side, because it would force redundant reads.